Turning on `schemars` lets the Anthropic Rust SDK, which is in beta, work with JSON schemas derived from your own Rust types. Those schemas are meant for structured outputs on the Claude API. `schemars` is a Cargo feature, an optional part of the `anthropic` crate, and you enable it from the command line:

```bash
cargo add anthropic --features schemars
```